# Which Claude Code option fits a customization task?

People who extend Claude Code with prompts, plugins and skills gained four tools in September 2026. Match the need to the tool.

| Need | Use | Added in |
|---|---|---|
| See prompt edits take effect on each request | `--system-prompt-snapshot off` | 2.1.267 (September 9, 2026) |
| Supply a very long subagent system prompt | `--append-subagent-system-prompt-file` | 2.1.261 (September 4, 2026) |
| Load many local plugins at once | `--plugin-dir` aimed at their parent folder | 2.1.265 (September 8, 2026) |
| Find skills that waste context | `/skill-doctor` | 2.1.261 (September 4, 2026) |

Choose `--system-prompt-snapshot off` when you are iterating on prompt text. It renders the system prompt anew for each request. Without it, the conversation's recorded prompt is reused. Release 2.1.267 also made subagents and sessions launched with `--system-prompt` or `--append-system-prompt` record their system prompt and tool definitions once, to keep the prompt cache stable.

Reach for `--append-subagent-system-prompt-file` when the subagent prompt is too big for the command line, since the flag reads it from a file.

Point `--plugin-dir` at a folder when you keep plugins side by side. Each child folder that has a manifest is loaded, and Claude Code notices children that are added or removed while it runs.

Run `/skill-doctor` when you suspect that too many skills are loaded. Its report covers which ones go unused and their context cost, so you can prune them.